**Appearance setting options in the Claude Console**

Appearance is the Claude Console setting that controls color mode, and it has three options. They are labeled System, Light, and Dark. A user who is logged in to a Console account selects one of the three at platform.claude.com/settings/general, and that selection becomes the color mode of the Console.